**Polling for the end of a task**

A polling loop that waits for a Claude Managed Agents session to finish its task will see the status change to `idle` on completion, although `idle` can also appear while a workflow run is open. The loop should not expect completed work to end the session. Ending is reserved for two events in this beta feature, archiving and an error that cannot be recovered from, and the status for either one is `terminated`.